Warp's skill-based self-improvement mechanism pairs a base skill, holding an agent's domain knowledge, with an improver skill that edits it in response to human feedback. According to the Claude Platform article on Warp dated August 26, 2026, the company was running this mechanism at scale across its open-source repo. Spec-writing agents, review agents and triage agents there each carried their own self-improvement loop.